An earnings update report written as a DOCX document needs a set layout: what each page holds and how its tables and bullets are formatted. Anthropic's anthropics/financial-services repository on GitHub supplies that layout as page-by-page templates whose table values are stand-ins, for example `+XXbps` or `$X.XX`, to be replaced with actual data. These templates belong to the earnings-analysis skill of the earnings-reviewer agent plugin and sit in its reference file named `report-structure.md`.